Nadia is laying out a virtual book-club app for Windows and has to decide how sharp each participant's video should be. She would prefer not to guess a number for every tile.

When subscribing to video in the Zoom Video SDK for Windows, she can pass one of six resolution values: `ZoomVideoSDKResolution_90P`, `ZoomVideoSDKResolution_180P`, `ZoomVideoSDKResolution_360P`, `ZoomVideoSDKResolution_720P`, `ZoomVideoSDKResolution_1080P` or `ZoomVideoSDKResolution_Auto`. The Zoom plugin's video-sdk/windows skill describes 360P as a good balance and 720P as HD quality, and it recommends Auto, which lets the SDK decide.

With the Canvas API, where the SDK renders into her window, the value is the third argument:

```cpp
canvas->subscribeWithView(hwnd, ZoomVideoSDKVideoAspect_PanAndScan, ZoomVideoSDKResolution_Auto);
```